**`CLOUD_ML_REGION=global` and 404 errors**

`CLOUD_ML_REGION=global` points Claude Code at global endpoints on Google Cloud's Agent Platform (formerly Vertex AI), which not all models support. If you get a "model not found" 404 with this setting, look under "Supported features" in Model Garden for global endpoint support. An unsupported model leaves two options:

- Name a supported model in `ANTHROPIC_MODEL` or `ANTHROPIC_DEFAULT_HAIKU_MODEL`.
- Give the model a region or multi-region location through its `VERTEX_REGION_CLAUDE_*` variable.